**Q: Running a prompt comparison: 40 prompt variants, all against the same annual report. Sending the report 40 times feels wasteful. What should I reach for?**

Use the Claude Files API, which is built on a create-once, use-many-times model. You upload the report a single time and get back a unique identifier, the `file_id`. Each of your 40 Messages API requests then points to that ID and doesn't carry the content again.

Two properties matter once the experiment ends. The report stays stored until you explicitly delete it or it reaches its configured expiration, so plan a cleanup step. It is also available to the entire workspace: any API key with access to that workspace can access the file, whichever key uploaded it.